Code-based grading, an LLM judge and human grading are the three ways an eval, a test that models take, can grade answers. The first has your code check the answer, the second hands it to a second model that decides whether it is right, and the third has a person read it. Claude Academy's Introduction to Evals course gives one rule for choosing: take the quickest method that is also reliable and scales.